Hobbyists ask a woodworking assistant plenty of easy questions about glue and finishes, then suddenly request a full cut list for a bookcase. Its developer keeps two separate chats, one light and one thorough, and copies context between them.

Per-message `effort` lets one conversation do both. A system message carries an `output_config` that sets the effort, enabled by beta `mid-conversation-output-config-2026-07-01`. On the Claude API and Vertex AI, any organization that sends the header can use it.

Supported models are Claude Opus 5, Opus 5.5, Opus 5.6, Sonnet 5.5, Sonnet 5.6, Haiku 5.5, Fable 5.1, Fable 5.2, Mythos 5.1 and Mythos 5.2. Claude Platform on AWS does not offer it on the Mythos models. Claude Sonnet 5.5 and Haiku 5.5 need thinking on, and Amazon Bedrock and Microsoft Foundry apply further model or hosting limits.